Moving a Model Context Protocol (MCP) extension from one lifecycle stage to another, for example from Experimental to Beta, is the only kind of change to it that needs a Core Maintainer's approval. Every other modification, such as adding an optional field during Beta, goes ahead without Core Maintainer review. Sign-off for those ordinary changes comes from the extension's own Extension Maintainers, who are listed in the repository's `MAINTAINERS.md`.